A travel-planning app uses an agent on Claude Managed Agents (beta) to research hotels. The team narrowed the network access of the agent's environment to a short list of hosts so that scripts could reach only the booking backend. Since then, the agent has been unable to read hotel review sites through its web tools.

The cause is the environment's networking mode. With `limited` networking, the `allowed_hosts` list also applies to the `web_search` and `web_fetch` tools, so those tools are held to the same hosts. The team can add the review sites to `allowed_hosts`, or switch the environment to `unrestricted` networking, which does not limit `web_search` or `web_fetch`. Self-hosted environments do not limit these two tools either. An existing environment is changed with `POST /v1/environments/{environment_id}`, sent with the header `anthropic-beta: managed-agents-2026-04-01`.